Claude Fable 5.2 (`claude-fable-5-2`) is Anthropic's most capable model open to all customers. It is built for demanding reasoning and long-horizon agentic work. On Claude Platform it is the model to consider starting with when the highest available capability is needed, as in agent sessions that run for hours, multistep deep research, and analysis carried through to a finished document, spreadsheet, or deck.